**Which MCP revision and library features do I need for Claude file transfers? Do I drop my old revisions?**

Keep them. Your remote MCP server needs to serve MCP revision 2026-07-28 over Streamable HTTP in addition to the revisions it serves today. Use a library version that supports 2026-07-28.

Uploads, where your tool receives a file from Claude, add one more library requirement: a tool must be able to return an `input_required` result carrying your own `_meta`. If you only return files to Claude (downloads), that extra requirement doesn't apply. Not every version qualifies: `@modelcontextprotocol/sdk` 1.32.2 supports neither direction. The underlying extension, `io.modelcontextprotocol/files`, is experimental and expected to have breaking changes.